Paying for tool calls and prose that add no accuracy is a typical sign that a newer Claude model is obeying old prompt lines too literally. In a support-desk evaluation run by Anthropic, Claude Opus 5 handled each ticket for less money once one such line was removed, and removing a second saved nearly the same amount. The first line was "verify twice"; the second was "be maximally thorough." Both are over-specific instructions of the kind added to a prompt to compensate for an older model.